When exactly was the agent told to stop, and by whom? A developer of a parking-garage app needs both answers for an incident timeline about a rate-adjusting agent, and he had planned to jot down the time by hand.

A self-hosted Claude Managed Agents server includes them in its reply to the pause request. That reply is the agent object with a `status` object, shortened here:

```json
{
  "id": "agent_local_011CYm1BLqPXpQRk5khsSXrs",
  "type": "agent",
  "status": {
    "type": "pausing",
    "paused_reason": {
      "type": "manual",
      "paused_by": { "type": "api_actor", "api_key_id": "server" },
      "paused_at": "2026-11-30T19:47:31.371070Z"
    }
  }
}
```

The timestamp is in `status.paused_reason.paused_at`, and the reason's `type` is `manual`. This `paused_by` value is what appears when the request used the server API key. Note that `status.type` reads `pausing` at this point; it becomes `paused` later, usually within 30 seconds.